**Adding a second kind of tool to the sample async request**

The sample Python async loop for the Claude Messages API declares just a custom `run_tests` tool and the wait tool:

```python
{"type": "wait_20261101", "name": "wait", "max_wait_seconds": MAX_WAIT_SECONDS},
```

Its branches aren't sufficient once the request gains a server tool, the MCP connector or programmatic tool calling. For example, a response may have a server tool call or an MCP connector call with no result. Extend the loop with the async tool cases for requests that include server tools.